The sprint board at a shipping-container tracking firm has a card titled "create storage bucket so Claude Opus 5.6 keeps nothing." The firm is eligible for Enterprise Frontier Safeguards on Amazon Bedrock, and an engineer assumed a bucket was the price of entry.

That card can be replaced. Claude Opus 5.6 normally requires 30-day data retention on Bedrock, but for a customer eligible for Enterprise Frontier Safeguards, the customer's own use of the model can qualify for zero data retention, with no Amazon S3 bucket required.

The new card should read "confirm with AWS that zero data retention is on for our account," and it should be finished before anyone relies on that status. A customer that already has a bucket connected has one more question for AWS: whether the bucket receives this model's data. The Cyber Verification Program is a separate matter with its own requirements.